`ooxml.md` is a documentation file of about 600 lines that the docx skill in the resume-generator demo (anthropics/claude-agent-sdk-demos) requires Claude to read in full, with no range limits, before implementing tracked changes. The "Document Library" and "Tracked Change Patterns" sections get special attention. Claude then unpacks the Word file:

```bash
python ooxml/scripts/unpack.py <file.docx> <dir>
```

The unpack script suggests an RSID, the kind of identifier seen in attributes like `w:rsidR="00AB12CD"`, and Claude copies it for use in the tracked changes.